`phone:write:batch_audios` and `phone:write:audio` are the two write scopes of the Zoom Phone Audio Library API, as mapped in the granular OAuth scopes reference of the Zoom plugin for Claude (anthropics/knowledge-work-plugins). They cover different endpoints:

```
Add audio items                                   phone:write:batch_audios
Add an audio item for text-to-speech conversion   phone:write:audio
```

Both scopes also have `:admin` and `:master` variants, such as `phone:write:batch_audios:admin` and `phone:write:audio:master`.